"Whose bucket is it, ours or theirs?" asks the operations manager at a fan-club chatbot company. A soccer club created the bucket in its own Google Cloud project, and the company attached it to the club's account.

The company serves Claude to end customers with Enterprise Frontier Safeguards (EFS), in beta, on Claude Models on Google Cloud (Google managed), and it set the bucket on the club's user profile through the beta data controls API.

The club holds the bucket, but one rule treats it as the company's. A Google Cloud project can hold EFS buckets for only one organization, and a bucket set on a profile counts as belonging to the platform that set it. Safety Cases, the reports that appear when automated review finds possible misuse, follow the bucket: cases about the club go to the club's bucket.